On Tuesday, a home cook tells Claude she wants recipes in grams. She expects to retype that at the top of every new chat and has even saved the sentence for pasting.

Written memory can spare her the repetition. Claude writes a note in one conversation, and in a later conversation that note is inserted into context before her first message. When she opens a brand new session on Thursday, Claude hasn't been told the preference again and doesn't have Tuesday's full conversation, yet the note is there for it to read. This is how Claude remembers preferences over time from the direct feedback she shares, so her part is to state the preference plainly.

Written memory is separate from parametric memory, the knowledge stored in the model's weights from training. Her preference reaches Claude as text in the context.